Neither a success nor an error from the Claude Messages API is an instant reading of a customer-managed encryption key. A success means the key works, or that it broke less than an hour ago, since requests can succeed for up to 1 hour afterward. An error seen just after a repair may remain for a few minutes. To settle the first case, resend the successful test request an hour after the organization webhook event (beta) `external_key.failed`.